**Q: I found the hosting folder for the Claude Agent SDK in Anthropic's claude-cookbooks repo. What does it actually deploy, and do I need a different agent for each platform?**

You don't. The `claude_agent_sdk/hosting` directory takes the research agent from the notebook `00_The_one_liner_research_agent.ipynb` and deploys it through three tiers: local Docker, Modal and Kubernetes. The agent, the container image and the HTTP interface are the same in all three. What changes from tier to tier is the operational machinery around the container.

Tier 1 is Local Docker. It runs that shared image on your own machine, so the container you try locally is the one the Modal and Kubernetes tiers also use. Its instructions are in `claude_agent_sdk/hosting/docker/README.md`.